**The text of Claude's replies in the Claude Code panel in VS Code is too small for me, and I'd like a different typeface too. Which settings do I touch?**

Two VS Code settings handle this in the Claude Code chat panel. `chat.fontSize` sets the size, in pixels, of the conversation text and the prompt box, and code blocks and tool output scale along with it. `chat.fontFamily` picks the font used for that same conversation text and prompt box.

Both require VS Code 1.104 or later, so update VS Code if you run an earlier version. Searching VS Code's settings for `chat font` brings them up. They also style VS Code's built-in chat, so the change is not limited to the Claude Code VS Code extension.